Diego tests a weather tool for an events company. On calm days his Rust server reported a failure, because the code treated "nothing found" as something going wrong, and the planners assumed the service was down.

In the Model Context Protocol (MCP) weather tutorial for Rust's `rmcp` crate, `get_alerts` counts a state with no active alerts as a success. Its structured content, the JSON returned beside the text, is simply an empty array.

```rust
let text = if alerts.is_empty() {
    "No active alerts for this state.".to_string()
} else {
    alerts.iter().map(format_alert).collect::<Vec<_>>().join("\n---\n")
};

dual_channel_result(text, &alerts)
```

`alerts` is a `Vec<Alert>`, `format_alert` renders one alert as text, and `dual_channel_result` packs the text and JSON into one successful result. A top-level array is first allowed in MCP revision 2026-07-28. When the upstream request fails, the tool returns `CallToolResult::error` instead.